**`retires_at` in the List Models response**

`retires_at` is a field on each `BetaModelInfo` object returned by List Models (`GET /v1/models`) in the beta Claude API. It holds an RFC 3339 datetime string with the model's currently scheduled retirement date. The date is not final: the schedule can be revised at any point until retirement occurs. The field's type is string or null, and it is `null` in two cases, namely while the model's `lifecycle` is `active` and while no retirement is scheduled.